**What can I change when updating a Claude API vault?**

*Which fields go in the body when I edit a vault?*

There are two body parameters: `display_name` and `metadata`. In the Managed Agents beta of the Claude API, the Update a Vault endpoint (`POST /v1/vaults/{vault_id}`) edits a vault, the object that stores credentials for agents during sessions. `display_name` gives the vault a new human-readable name, and `metadata` patches its map of keys and string values. Both parameters are optional. A request body that sets both looks like this:

```json
{
  "display_name": "Example vault",
  "metadata": {
    "environment": "production"
  }
}
```